"Skipped, sorry" is what one developer's apartment-listing assistant sends back for browser actions it didn't perform after an earlier action failed. The wording seemed harmless to improvise, but Claude Platform's browser use tool requires fixed text. When a call fails and the same turn's later calls are left unrun, each one's `tool_result` must say exactly "Not executed: an earlier action in this turn failed." The answer also carries `is_error` set to true and the call's `toolset_name`.

This matters when you drive the browser toolset class (beta in the Python and TypeScript SDKs) with your own loop. The SDK's tool runner, which can run the loop for you, sends the same answer. In TypeScript:

```typescript
const NOT_EXECUTED = "Not executed: an earlier action in this turn failed.";
results.push({
  type: "tool_result",
  tool_use_id: call.id,
  toolset_name: call.toolset_name,
  content: NOT_EXECUTED,
  is_error: true
});
```